The Vals plugin, made by Val Town and listed in the Claude marketplace, packages two kinds of things together. One is the Val Town MCP server. The other is a set of platform skills for working on Val Town, which Val Town lists as HTTP vals, cron/intervals, SQLite, email, OAuth, React UI, third-party integrations and templates. Installing Vals brings both the server and these eight skill areas in one plugin.